Once the bundled Qt5 libraries sit in `lib/zoom_video_sdk` with their symlinks, that directory still has to be added to the library path for the Zoom Video SDK on Linux. The Qt5 dependencies guide in the partner-built Zoom plugin (Anthropic's knowledge-work-plugins repository) does this with one line that keeps the current entries and puts the SDK directory at the end:

```bash
export LD_LIBRARY_PATH=$LD_LIBRARY_PATH:/path/to/lib/zoom_video_sdk
```

The variable being extended is `LD_LIBRARY_PATH`.